**Mounting a repository is the only step**

Giving an agent skills from GitHub takes nothing more than mounting the right repository in a Claude Managed Agents session. Discovery runs automatically when the session starts, and what it finds belongs to the agent for that session. The feature dates from August 7, 2026, and depends on location: the skills must be stored in the repository's root `.claude/skills` directory.